`ANTHROPIC_API_KEY` is the environment variable from which the Anthropic Python SDK client reads its Claude API key by default. With the variable set, the `api_key` argument is optional. Adding `ANTHROPIC_API_KEY="my-anthropic-api-key"` to a `.env` file and loading it with python-dotenv keeps the key from being stored in source control.

```python
import os
from anthropic import Anthropic

client = Anthropic(
    # This is the default and can be omitted
    api_key=os.environ.get("ANTHROPIC_API_KEY"),
)
```